**Q: Our product routes between Haiku, Sonnet, Opus and Fable. Can customers' Linked billing cover all of those tiers?**

It can, provided you use supported model IDs. Linked billing (beta on the Claude API) works with these:

- **Haiku:** `claude-haiku-4-5-20251001`, `claude-haiku-5-5`
- **Sonnet:** `claude-sonnet-4-6`, `claude-sonnet-5`, `claude-sonnet-5-5`, `claude-sonnet-5-6`
- **Opus:** `claude-opus-4-5-20251101`, `claude-opus-4-6`, `claude-opus-4-7`, `claude-opus-4-8`, `claude-opus-5`, `claude-opus-5-5`, `claude-opus-5-6`
- **Fable:** `claude-fable-5`, `claude-fable-5-1`, `claude-fable-5-2`
- **Mythos:** `claude-mythos-preview`, `claude-mythos-5`, `claude-mythos-5-1`, `claude-mythos-5-2`

Compare your router's IDs against that list. Whichever model you call, requests that send `billing_policy` need the beta header `user-profiles-billing-2026-10-01`.